For the Claude Code error `Couldn't open Claude Desktop`, open Claude Desktop yourself and then run `/desktop` or `claude --desktop` again. On macOS or Windows, you can read the failed command's full error output by retrying with debug logging on and checking the debug log. In a session, run `/debug` and then `/desktop`. In your shell, run:

```bash
claude --desktop --debug-file <path>
```